**Telling a client where to send the user, and why**

When an MCP server needs a user to finish something in a browser, the client needs three pieces of information: a destination, a unique handle for the exchange, and an explanation the user can read. SEP-1036, the Model Context Protocol's Final Standards Track proposal created 2025-07-22, puts these in the string fields `url`, `elicitationId` and `message`. All three are required, together with `mode: "url"`, and a request shaped this way is a URL mode elicitation request. The SEP records the design as accepted and does not reflect protocol changes made after finalization.